Exact wording in the last few turns of a conversation can survive when the older part is summarized. On the Claude API, the summary goes first and the recent turns follow it unchanged, word for word. If the model is one with preserved thinking, the thinking in those retained turns can remain valid too. This option came with on-demand compaction, which the Messages API gained in beta on September 14, 2026 under the `compact-2026-09-04` beta header.